For a week, a developer at a wholesale flower auction has been combing through the company proxy's access logs, trying to prove that the bidding assistant's outbound traffic goes through it. The assistant reaches internal MCP servers over an MCP tunnel in Claude Enterprise.

The tunnel client, the part of the tunnel stack that connects out to Anthropic, has a `doctor` command that shows how it connects. On Docker Compose, run it in the deployment directory:

```bash
docker compose exec tunnel-client /tunnel-client doctor --config /etc/tunnel-client/config.yaml
```

The Verify connection checks, which search the tunnel client's log for `relay authenticated`, can't settle the question. A tunnel client that lacks the HTTP forward proxy's address connects directly to Anthropic and passes those checks too. On Helm, `doctor` runs through `kubectl exec` on each pod.